For a lobby screen at a coworking space, a technician wants to show which Zoom calls are happening right now, while the manager wants a separate view of the month ahead. Both views can come from the same endpoint, `GET https://api.zoom.us/v2/users/me/meetings`, by changing its `type` query parameter.

According to the meeting-lifecycle example in the partner-built Zoom plugin (anthropics/knowledge-work-plugins), that parameter takes three values. The value `scheduled` returns future meetings, `live` returns meetings that are currently active, and `upcoming` returns meetings within the next 30 days. The lobby screen therefore uses `live`, and the manager's view uses `upcoming`:

```bash
curl "https://api.zoom.us/v2/users/me/meetings?type=live&page_size=30" \
  -H "Authorization: Bearer ACCESS_TOKEN"
```

These list values are words, unlike the numeric `type` used when creating a meeting, where `2` means scheduled.